**Annotated listing: thinking summaries and answer from Claude Opus 5.6 in TypeScript**

The numbered notes below explain this Claude API TypeScript SDK program.

```typescript
import Anthropic from "@anthropic-ai/sdk";

const client = new Anthropic();

const stream = client.messages.stream({                      // (1)
  model: "claude-opus-5-6",
  max_tokens: 64000,
  thinking: { type: "adaptive", display: "summarized" },     // (2)
  messages: [{ role: "user", content: "Analyze this problem" }],
});

for await (const event of stream) {                          // (3)
  if (event.type === "content_block_start") {                // (4)
    if (event.content_block.type === "thinking") console.log("\n[Thinking...]");
    if (event.content_block.type === "text") console.log("\n[Response:]");
  } else if (event.type === "content_block_delta") {
    if (event.delta.type === "thinking_delta") {             // (5)
      process.stdout.write(event.delta.thinking);
    } else if (event.delta.type === "text_delta") {          // (6)
      process.stdout.write(event.delta.text);
    }
  }
}
```

1. The return value of `client.messages.stream(...)` goes straight into a variable. The asynchronous part is the iteration that follows.
2. Adaptive thinking is the only setting Claude Opus 5.6 accepts. `display: "summarized"` asks for readable summaries, which this model leaves empty by default. With it, one request streams both reasoning summaries and the answer.
3. `for await` yields one event at a time, and `event.type` says what kind of event it is.
4. A `content_block_start` event marks the opening of a content block, a unit of the response such as thinking or text. Its `event.content_block.type` tells which one is beginning, so this is the place to print a heading.
5. A delta is an increment of a block's content. Thinking deltas keep their content in `event.delta.thinking`. On Claude Opus 5.6, each summary appears when its thinking block ends.
6. Answer fragments come as `"text_delta"` deltas. Passing each `event.delta.text` to `process.stdout.write` shows the reply while it is being generated.